**Interview practice: designing a purchase order intake service on the Claude API**

*Prompt: thousands of purchase orders arrive as PDFs each week, and every one must be checked against a single supplier price book. Outline a design.*

A strong answer matches each need to a Claude Platform feature.

**Volume.** The orders go through the Message Batches API, which processes many PDFs in one request. Batch processing is one of the two approaches recommended for high-volume PDF work. The other is prompt caching, meant for documents that are analyzed repeatedly, and here that is the price book.

**Delivery of the price book.** A base64-encoded PDF rides inside the Messages API request itself, so each request would carry the encoded book again. Uploading it with the Files API and referencing its `file_id` avoids the encoding overhead and keeps payloads small. The candidate should check the platform first: Amazon Bedrock and Google managed Claude Models on Google Cloud take base64 sources only, and Microsoft Foundry needs a Hosted on Anthropic deployment for `file_id` sources.

**Getting values into other systems.** PDF support combines with tool use. Claude can extract specific information from an order, such as a part number or a quantity, and use it as the input to a tool.

**Cost.** No PDF surcharge needs to be budgeted. Standard API pricing applies, and a file's token count depends on its total extracted text and its number of pages.

*Follow-up:* some suppliers send .xlsx files. Binary formats like that aren't supported in `document` blocks, so convert them to text or PDF first.